The Wflow plugin for Claude includes five skills for working in wflow.com: `approval-paths`, `audit-trail`, `issued-invoices-import`, `missing-recurring-invoices` and `user-management`. They deal, in the same order, with approval templates, event-history PDFs, outgoing invoices created in other systems, regular received invoices absent for a month, and users and roles. The plugin requires the wflow MCP server.